**Q: I maintain a .NET integration and I'm auditing when the auth options landed in Anthropic's Foundry package. Which release brought Workload Identity Federation, and did anything else come with it?**

It was version 0.6.0 of `Anthropic.Foundry`, the Foundry package of the Anthropic C# SDK, released on 2026-05-05. Three authentication features were added to the client together in that release: Workload Identity Federation, interactive OAuth and auth profiles. For your audit, 0.6.0 is the starting point for all three. An integration still pinned to 0.5.0 (2026-03-16) or an earlier version predates them and would need an upgrade before using any of them.